An access administrator at a hospital supplier set up a custom role for her procurement team in the company's Anthropic organization. After exporting the member list, she sees only labels like `user` and `admin`, and she wonders whether her custom assignments were lost.

The export is showing a different kind of role. In the Claude Compliance API's List organization users response, from `GET /v1/compliance/organizations/{org_uuid}/users`, the `organization_role` field holds the user's built-in role within the organization. That role is distinct from any custom RBAC (role-based access control) roles that may also be assigned to the same person.

A member whose record reads `"organization_role": "user"` may therefore hold custom roles as well. She should title that column "built-in role" in her report and avoid reading it as evidence about which custom roles someone has.